No runtime check stands between Claude's generated input and the `run` function of a JSON Schema-based tool in the Anthropic TypeScript SDK's beta tool runner. If validation is needed, `run` has to perform it. This applies to tools built from `name`, `description`, `run`, and an `inputSchema` with `type: "object"`, `properties`, and `required`, using the helper `betaTool`.

```typescript
import { betaTool } from "@anthropic-ai/sdk/helpers/beta/json-schema";

const calculateSumTool = betaTool({
  name: "calculate_sum",
  description: "Add two numbers together",
  inputSchema: {
    type: "object",
    properties: { a: { type: "number" }, b: { type: "number" } },
    required: ["a", "b"]
  },
  run: async (input) => {
    if (typeof input.a !== "number" || typeof input.b !== "number") {
      return "a and b must be numbers";
    }
    return String(input.a + input.b);
  }
});
```